`createUserAutoActivate(userInfo, accessToken)` is an example function in the Zoom plugin of anthropics/knowledge-work-plugins that creates a Zoom user with the action `'autoCreate'`. The user type defaults to 2 (Licensed). If the caller supplies no password, the function calls a helper that base64-encodes 16 random bytes from Node's `crypto` module and appends `'!Aa1'`.

```javascript
function generateSecurePassword() {
  const crypto = require('crypto');
  return crypto.randomBytes(16).toString('base64') + '!Aa1';
}
```